**Two hosts, two kinds of proof: Linked billing at the HTTP level**

An app that uses per-customer credentials in Linked billing (Claude Platform OAuth, a Beta Service whose endpoints and parameters can change and which might not suit production use) makes two sorts of calls. One asks Claude for output on a customer's bill. The other renews that customer's tokens.

**Calling Claude.** The customer's OAuth access token stands in for your operator service account's credential. Send it as a bearer token in the `Authorization` header, and send no `x-api-key` header. The equivalents elsewhere are `anthropic.Anthropic(auth_token=customer_access_token)` in the Python SDK and the `ANTHROPIC_AUTH_TOKEN` variable for the `ant` CLI; unset `ANTHROPIC_API_KEY` where you use the token. On `/v1/messages` and `/v1/chat/completions`, the token is enough to bill the customer. The `anthropic-user-profile-id` header and `billing_policy` aren't needed.

**Renewing the tokens.** No SDK covers `auth.claude.com`, so this is a plain HTTP POST to `https://auth.claude.com/v1/oauth/token`. The JSON body carries the refresh token and your app's client authentication:

```json
{
  "grant_type": "refresh_token",
  "refresh_token": "<the stored refresh token>",
  "client_id": "clid_01ABcDeFgHiJkLmNoPqRsTuV",
  "client_assertion_type": "urn:ietf:params:oauth:client-assertion-type:jwt-bearer",
  "client_assertion": "<JWT>"
}
```

The client assertion is a JWT that your identity provider issues for your app's **Expected audience**.

**Reading the reply.**

| Field | Meaning |
|---|---|
| `access_token` | The new token for calling Claude |
| `refresh_token` | Replaces the one you just sent |
| `expires_in` | Access token lifetime, in seconds |
| `refresh_token_expires_in` | Refresh token lifetime, in seconds |

The access token you held before the refresh stops working within a few minutes, so running code needs the new one promptly.